Marguerite keeps the books for a bakery and uses a terminal chatbot her nephew set up. When she switches from invoices to supplier orders, she restarts the whole program so that the earlier talk doesn't carry over.

No restart is needed if the chatbot is the Python client from the MCP (Model Context Protocol) client tutorial, 2026-07-28 version. Typing `clear` at the `Query:` prompt empties `self.messages`, the list holding the conversation, so Claude starts fresh while the session continues. Typing `quit` exits, and so does reaching end of input, which Python reports as `EOFError`. Pressing Enter on an empty line is ignored. Input is lowercased before the comparison, so `Clear` and `QUIT` work too.

```python
if query.lower() == "quit":
    break
if not query:
    continue
if query.lower() == "clear":
    self.messages.clear()
    print("\nConversation cleared.")
    continue
```